Claude Sonnet 5.6 on Amazon Bedrock, like Claude Opus 5.6, needs an endpoint-level check in addition to the platform-level one. Both models are available on `bedrock-runtime` only, unless Anthropic's docs add Mantle, and that endpoint's documentation page names the features it lacks. Compare the features that the calling code uses against that page. Claude Fable 5.2 and Claude Mythos 5.2 require the same check, because `bedrock-runtime` is their only Bedrock endpoint too.